# Design note: two separate changes to union names in the Claude API Go SDK v2

Teams moving Managed Agents beta code to Go SDK v2 (Claude API version `2026-10-21`) meet two changes to unions, the structs that hold one variant in an `Of...` field. They arrive at different times, so a migration plan should track them separately.

**Signature change in v2.** Required one-value fields became constants, which leaves callers no type to pass. Five constructors drop `type_`: `BetaManagedAgentsEventParamsOfUserToolConfirmation`, `BetaManagedAgentsEventParamsOfUserDefineOutcome`, `BetaManagedAgentsDeploymentInitialEventParamsOfUserDefineOutcome`, `BetaManagedAgentsMultiagentRosterEntryParamsOfBetaManagedAgentsAgents`, and `BetaManagedAgentsMultiagentRosterEntryParamsOfBetaManagedAgentsAdvisors`.

**Spelling change in the latest version.** Six beta union fields lose a stray `s`. `OfBetaManagedAgentsAgents` is now `OfBetaManagedAgentsAgent`, and `OfBetaManagedAgentsAdvisors` is now `OfBetaManagedAgentsAdvisor`. These two have constructors, which follow the rename. The other four have none in v2:

- `OfBetaManagedAgentsMultiagentSelf` replaces `OfBetaManagedAgentsMultiagentSelfs`.
- `OfBetaManagedAgentsAgentWithOverrides` replaces `OfBetaManagedAgentsAgentWithOverridess`.
- `OfBetaManagedAgentsModelConfigEffortBetaManagedAgentsEffortLevel` replaces `OfBetaManagedAgentsModelConfigsEffortBetaManagedAgentsEffortLevel`.
- `OfContainer` replaces `OfContainers` in beta unions only, and `MessageCreateParamsContainerUnion` retains `OfContainers`.

**Where the changes overlap.** The two multiagent roster constructors are affected by both. On the latest version they are called without `type_` and are named `BetaManagedAgentsMultiagentRosterEntryParamsOfBetaManagedAgentsAgent` and `BetaManagedAgentsMultiagentRosterEntryParamsOfBetaManagedAgentsAdvisor`.

**Consequences for the codebase.** The correct spelling depends on which v2 release is installed, since older v2 releases still have the `s`. When Go reports one of these names as `undefined` or an `unknown field`, switch to the alternate spelling. A global replacement of `OfContainers` is unsafe, because it would also rename the field on `MessageCreateParamsContainerUnion`.